**A token count that fails because of tool settings**

Counting tokens for a request can return a 400 `invalid_request_error` because of its `tool_choice` value. On Claude models without support for forced tool use, the Claude API's token counting endpoint is among the places that refuse the types `any` and `tool`, with a message saying they `are not supported for this model`. Changing the type to `none` or to `auto` avoids this error, and `auto` is what applies by default.